**Q: My understanding is that "mute everyone" in the Zoom Video SDK for Web is a host action. Do I have that right?**

Yes. The API reference in the partner-built Zoom plugin marks both `muteAllAudio()` and `unmuteAllAudio()` as host methods; they mute or unmute everyone. They belong to Stream, the media object obtained from `VideoClient.getMediaStream()` after joining the session.

The remaining basic audio calls sit on the same object. `startAudio(options?)` starts audio and `stopAudio()` stops it. `muteAudio(userId?)` and `unmuteAudio(userId?)` mute and unmute, each with an optional user ID, and `isAudioMuted(userId?)` returns a boolean that says whether audio is muted.

```typescript
if (client.isHost()) {
  stream.muteAllAudio();
}
const muted = stream.isAudioMuted(userId); // boolean
```